Two proposed community groups can look so alike that it is unclear whether both are needed. The Model Context Protocol (MCP) community met this case when the reasons given for one group occasionally resembled those of `hosting`; that group was `enterprise`. In the end, a distinction was reached under which neither group counted as a direct subset of the other. SEP-1302 (created 2025-08-05, status Final), which defined MCP Working Groups and Interest Groups, recorded this episode to illustrate the potential for overlap in scope.